**When to write assertions for Agent Skills evals**

Assertions are the specific pass/fail checks in an Agent Skills eval, a structured evaluation of a skill's output. They are not part of the first draft of the test cases. At that stage the author defines only the prompts and the expected outputs, meaning human-readable descriptions of success. Assertions are added after the first run, once the author has seen what it produces.